# Undoing a recent change to restore thinking blocks

Undoing the change is an alternative response to the Claude API's 400 "bound to a different conversation" error when the change was recent. On preserved-thinking models such as `claude-haiku-5-5`, putting back what your code altered makes the thinking from before the change valid once more. The thinking produced since the change then fails. Either remove those newer blocks, or continue sending `thinking.block_binding.prefix_mismatch_behavior` as `"drop_block"` with the beta header `thinking-binding-controls-2026-08-01`, which has the API discard invalid blocks.